Text and tool calls remain subject to the effort setting even when Claude reasons about nothing beforehand. In such a Messages API response, the answer or the first tool call starts right away, and reasoning blocks are absent, although Claude Sonnet 5.5 with `"between_tools"` still sends progress updates as thinking blocks. This is the behavior of turning off thinking, which a request selects through `thinking.type` on a model that allows it.